Why might a burst of fast-speed Claude calls finish with only slight delays even though some were rate limited? Fast mode rate limits refill their tokens continuously, so the wait they impose is typically short. The Anthropic SDK reads that wait from the `retry-after` header on the `429` response, holds off for that long, and tries again. By default it makes up to two such attempts, a count controlled by the SDK's retry setting (`max_retries` in Python).